**One of my plugin's slash commands has grown into a long file that does several jobs. How should I restructure it, and what should I test afterward?**

The best practices in the plugin-dev plugin's command-development reference say Claude Code plugin commands should stay focused. Each command should have one clear purpose, complex logic should be delegated to scripts, and agents should be used for multi-step workflows. For a command that does several jobs, that means narrowing it to a single purpose and moving the heavier work into scripts or agents.

For testing, the reference says to test across installations, and it lists three checks: verify that paths work everywhere, test with different arguments and validate error cases.